A prompt like "read this article and check my operating system" needs two kinds of tool: one that the Claude API runs (web fetch) and one that your program runs (a shell command). There is no separate parameter for each kind. In the Python SDK, both definitions go into a single list given to `client.messages.create`, namely the `tools` array.

```python
client = anthropic.Anthropic()

response = client.messages.create(
    model="claude-opus-5-6",
    max_tokens=4096,
    tools=[
        {"type": "web_fetch_20250910", "name": "web_fetch", "max_uses": 5},
        {
            "name": "run_command",
            "description": "Run a shell command on this computer and return its output.",
            "input_schema": {
                "type": "object",
                "properties": {
                    "command": {"type": "string", "description": "The command to run"}
                },
                "required": ["command"],
            },
        },
    ],
    messages=[
        {
            "role": "user",
            "content": "Read https://example.com/article and run uname -a to check my operating system.",
        }
    ],
)
```